# The Six Agents of the PR Review Toolkit Compared

The PR Review Toolkit plugin bundles 6 review agents, each focused on a different aspect of code quality. The command `/pr-review-toolkit:review-pr`, found at `plugins/pr-review-toolkit/commands/review-pr.md` in the anthropics/claude-plugins-official repository, combines them into a comprehensive pull request review and picks among them according to what changed.

| Agent | When it applies | What it does |
|---|---|---|
| code-reviewer | Always | Checks CLAUDE.md compliance, detects bugs and issues, reviews general code quality |
| pr-test-analyzer | Test files changed | Reviews behavioral test coverage, identifies critical gaps, evaluates test quality |
| comment-analyzer | Comments or docs added | Verifies comment accuracy against the code, identifies comment rot, checks documentation completeness |
| silent-failure-hunter | Error handling changed | Finds silent failures, reviews catch blocks, checks error logging |
| type-design-analyzer | Types added or modified | Analyzes type encapsulation, reviews invariant expression, rates type design quality |
| code-simplifier | After the review has passed | Simplifies complex code, improves clarity and readability, applies project standards, preserves functionality |

Three patterns separate the agents. Only code-reviewer is unconditional, so it is applicable to every set of changes. Four agents depend on the content of the change: pr-test-analyzer, comment-analyzer, silent-failure-hunter and type-design-analyzer each need a matching kind of edit before they become applicable. The condition on code-simplifier concerns timing instead, because it comes after a passing review in order to polish and refine the code.